Twenty minutes was too long for Henrik, a backend developer who ships several small fixes a day. During an early trial of Anthropic's automated pull request reviewer, he would open a change, wait, move to another task and lose his place. He wants to know whether the wait is shorter now.

According to Anthropic, it is. When Code Review, the Claude Code feature that reviews pull requests, reached general availability on October 15, 2026, Anthropic said most reviews finished about 3x faster than during the research preview, down from about 20 minutes to 6-10 minutes. Faster reviews were one of the things preview teams had asked for. The figure covers most reviews rather than all of them, so Henrik can plan around 6-10 minutes as the typical wait, not a guarantee.